**How big is the network behind the Zocdoc plugin for Claude? I'm wondering how many doctors and insurance plans it includes.**

Zocdoc's listing in the Claude marketplace gives three figures for its coverage: 250,000+ doctors, 200+ specialties, and 20,000 insurance plans. The doctor and specialty counts carry a plus sign, while the insurance plan count is stated as a flat 20,000. These are the listing's own numbers for Zocdoc, a service for finding and booking care. The listing says that with this coverage users can find the right care and get seen sooner.